The run is over, and an agent has saved a brief for a florist's seasonal catalog. The shop's developer holds the ID of the run and is trying to build a download link out of it.

In Claude Managed Agents, a file produced during a session (one run of an agent) is downloaded by its own file ID. The session ID is used for listing the session's files, through `GET /v1/files?scope_id=$SESSION_ID`, and it has no place in the download URL. The contents come from a `GET` to `https://api.anthropic.com/v1/files/$FILE_ID/content`:

```bash
curl "https://api.anthropic.com/v1/files/$FILE_ID/content" \
  -H "x-api-key: $ANTHROPIC_API_KEY" \
  -H "anthropic-version: 2026-10-21" \
  -o downloaded_file.txt
```

This cURL request sends two headers only, `x-api-key` and `anthropic-version: 2026-10-21`. The `-o downloaded_file.txt` option writes the response to a local file, so the florist's brief ends up on disk under that name.